**Building an "Open in Claude Code" button**

A tool of your own can offer a button that launches Claude Code in Claude Desktop with the task already written in the composer. The button points to a `claude://` deep link, a URL type that the desktop app handles on macOS, Windows, and Linux, and the URL-encoded parameters carry the prompt and the folder. The address to use is `claude://code/new`:

```
claude://code/new?q=Fix%20the%20failing%20test&folder=%2FUsers%2Fme%2Frepo
```

After clicking, the user sees "Fix the failing test" prefilled and gets a confirmation dialog before `/Users/me/repo` becomes the working directory.